A first draft of a scholarship-application agent opens whatever file path Claude names and attaches it, on the theory that Claude only knows about the student's essays. The agent visits dozens of unfamiliar sponsor sites.

That draft is unsafe with the `file_upload` member of the Claude API's browser use tool. Claude writes each path while reading untrusted pages, so a malicious page could direct the upload of any file the executor (the application's browser automation) can read, sending it to a site the page controls. The fix is to resolve every path, following symlinks and `..` segments, and accept only files inside a dedicated, allowlisted upload directory containing the essays for this task.

One shortcut needs ruling out as well. The upload directory must differ from the browser's download directory; if the two are shared, every file a page causes the browser to download becomes uploadable.